# Paragraphs, text runs and symbols in the `docx` JavaScript library

Text in the `docx` library is built from two layers. A `Paragraph` is a block that controls layout, and it lists its runs in `children`. A `TextRun` is a stretch of characters with its own formatting. The "DOCX Library Tutorial" (`docx-js.md`), part of the docx skill in Anthropic's Resume Generator demo, illustrates both.

On the paragraph, `alignment` positions the text, `spacing` sets the gap `before` and `after` it, and `indent` sets the `left` and `right` indents. On the run, the options cover emphasis (`bold`, `italics`, `underline`, `strike`), appearance (`color`, `size`, `font`, `highlight`) and position or case (`superScript`, `subScript`, `smallCaps`).

```javascript
new Paragraph({
  alignment: AlignmentType.CENTER,
  spacing: { before: 200, after: 200 },
  indent: { left: 720, right: 720 },
  children: [
    new TextRun({ text: "Bold", bold: true }),
    new TextRun({ text: "Italic", italics: true }),
    new TextRun({ text: "Underlined", underline: { type: UnderlineType.DOUBLE, color: "FF0000" } }),
    new TextRun({ text: "Highlighted", highlight: "yellow" }),
    new TextRun({ text: "SMALL CAPS", smallCaps: true }),
    new SymbolRun({ char: "2022", font: "Symbol" }), // Bullet •
    new SymbolRun({ char: "00A9", font: "Arial" })   // Copyright ©
  ]
})
```

The last two children are of a third kind. `SymbolRun` inserts a symbol identified by a character code and a font: code "2022" in the Symbol font gives a bullet, and code "00A9" in Arial gives the copyright sign.

One rule governs how lines are divided between these layers. According to the tutorial, a line break must never be written as `\n` inside a run, so `new TextRun("Line 1\nLine 2")` is incorrect. Two lines require two `Paragraph` elements, each holding a `TextRun` of its own.